Some websites offer no API, which leaves the browser as the way to automate them. Claude Code handles such sites, along with form filling and web app testing, by taking control of your browser and using the sessions that you are already logged in to. The integration that provides this browser automation is named Chrome.